One feature's eval results may stay flat round after round while a Claude-powered app is being tuned, whatever content is added for it. The fault may be in the grading rather than the app: the rubric could be slightly off for that feature, or its canonical answer could be out of date. Checking the eval's trustworthiness at the start does not rule this out, and no suspicious score spike gives it away. The name for this pattern is mid-run grader drift.